**Declaring what input an MCP tool accepts**

To call a tool correctly, a client has to know its parameters, their types, and which of them must be supplied. A Model Context Protocol (MCP) server in version 2026-07-28 states all of this as JSON Schema, so inputs can be validated by type and the required and optional parameters are clearly documented. The schema lives in the tool's `inputSchema` field. The tool `calculator_arithmetic` uses it to demand a single string named `expression`:

```json
"inputSchema": {
  "type": "object",
  "properties": {
    "expression": {
      "type": "string",
      "description": "Mathematical expression to evaluate (e.g., '2 + 3 * 4', 'sin(30)', 'sqrt(16)')"
    }
  },
  "required": ["expression"]
}
```